**Q: How often should an MCP tool report progress? Mine gets used from Claude Code both locally and from a hosted URL.**

Send progress updates well under five minutes apart. Claude Code ends a tool call when the tool goes too long without a progress update or a result, a limit called the idle timeout. There are two defaults: five minutes when Claude Code connects at a URL over HTTP, and 30 minutes when the server runs on your own computer over stdio.

Five minutes is the shorter of the two, so a tool that reports comfortably inside that window won't time out over either connection. An update about once a minute, for example after each finished piece of work, leaves plenty of margin.